**Agent mode in Copilot Chat for trying a skill**

**Agent** mode is the Copilot Chat setting used to try an Agent Skill in VS Code with GitHub Copilot. The steps are:

1. Open the project in VS Code.
2. Open the Copilot Chat panel.
3. Select **Agent** from the mode dropdown at the bottom of the chat panel.
4. Ask something that matches the skill, such as "Roll a d20" for the dice-rolling skill `roll-dice`.

The agent may ask for permission to run a terminal command. Allowing it lets the command run, and `roll-dice` then returns a random number between 1 and 20.